A maintenance engineer inherits a Windows desktop app that embeds Zoom meetings. She follows a guide, yet the error codes her build returns don't match the ones listed, and she wonders whether the guide or her code is wrong.

She should first check which SDK version the project uses. The zoom-meeting-sdk-windows skill, part of the partner-built Zoom plugin in Anthropic's knowledge-work-plugins repository, bases all of its documents on Zoom Windows Meeting SDK v6.7.2.26830. That SDK is Zoom's native C++ kit for embedding meetings in Windows applications. The skill warns that other versions may have different required callback methods, different error codes and different API behavior. If her project uses another release, the mismatch may come from the version difference, so she should compare her SDK version with v6.7.2.26830 before trusting the listed codes.